**Is interleaved thinking an Opus-only thing?**

No. Interleaved thinking, Claude's reasoning between tool calls, is supported across model families:

- **Fable:** `claude-fable-5-2`, `claude-fable-5-1`, `claude-fable-5`
- **Mythos:** `claude-mythos-5-2`, `claude-mythos-5-1`, `claude-mythos-5`, `claude-mythos-preview`
- **Opus:** `claude-opus-5-6`, `claude-opus-5-5`, `claude-opus-5`, `claude-opus-4-8`, `claude-opus-4-7`, `claude-opus-4-6`, `claude-opus-4-5-20251101`
- **Sonnet:** `claude-sonnet-5-6`, `claude-sonnet-5-5`, `claude-sonnet-5`, `claude-sonnet-4-6`
- **Haiku:** `claude-haiku-5-5`, `claude-haiku-4-5-20251001`

Two of those twenty IDs come with a condition. Claude Opus 4.5 (`claude-opus-4-5-20251101`) and Claude Haiku 4.5 (`claude-haiku-4-5-20251001`) interleave only with extended thinking, which is deprecated, and the interleaved thinking beta. On the Messages API the feature is otherwise on by default, as part of adaptive thinking.